**When an MCP task waits on the client**

Sometimes a server running a `tools/call` asynchronously needs something from the client before it can continue. The client learns what is needed by polling with `tasks/get` and reading `inputRequests`, which it MUST inspect. It SHOULD then send its answers as `inputResponses` in later `tasks/update` requests. The status that marks this blocked state is `input_required`. These rules come from the Model Context Protocol (MCP) Tasks Extension proposal, SEP-2663 (created 2026-04-27, Final), which records the accepted design and does not reflect later protocol changes.